During review of a grant-writing assistant, a junior engineer flags a line of Python as clutter: a list holding one dated string. The assistant gives Claude Opus 5.6 a token allowance for each proposal, and she can't see why the string matters.

That string is a beta header. Beta headers open up experimental features and new model capabilities before they join the standard Claude API. The allowance is a task budget, an advisory token total for the agentic loop. It is still in beta and requires `task-budgets-2026-03-13`, so the line stays. In the Python SDK it goes in `betas` on a `client.beta.messages` call:

```python
with client.beta.messages.stream(
    model="claude-opus-5-6",
    max_tokens=128000,
    output_config={"task_budget": {"type": "tokens", "total": 64000}},
    messages=[{"role": "user", "content": "Draft the proposal."}],
    betas=["task-budgets-2026-03-13"],
) as stream:
    response = stream.get_final_message()
```